**Found a bare file ID in an old log line, with no note about what it was. In Python, can I ask the Claude Files API about just that one file?**

Pass the ID to `retrieve_metadata`, the Python SDK method that returns information about one specific file:

```python
file = client.files.retrieve_metadata(file_id)
print(file)
```

There's no need to list all your uploads and search through them. The call gives you metadata, meaning a description of the file, and not its contents. One value worth reading there is `downloadable`: it is `true` for files created by skills or the code execution tool, and `false` for files you uploaded, which can't be downloaded. Files are scoped to the workspace they were uploaded in, so make the request in that workspace.